Zoom OAuth error 4705 has the message "Grant type is not supported from token endpoint." It means the token endpoint does not support the grant type that the request named. The OAuth error reference in the Zoom plugin for Claude says to use a valid grant type against `https://zoom.us/oauth/token` and offers these examples:

```
authorization_code
refresh_token
account_credentials
client_credentials
urn:ietf:params:oauth:grant-type:device_code
```